Claude can describe electric vehicle coverage in Anthropic's example car insurance chatbot only if the necessary facts are in its context, so a retrieval-augmented generation (RAG) integration might be needed. Describing that coverage sits alongside three related duties: addressing the unique insurance needs of electric vehicles, responding to later questions about a quote or insurance details, and sharing links to sources where appropriate. The customer support agent guide gathers all four under the task named product information.